**Q: Does my Anthropic organization's data retention setting matter for the CopilotKit finance assistant quickstart?**

It does. The finance assistant in `managed-agents/copilot-kit-ag-ui` of anthropics/claude-quickstarts lists an organization with 30-day data retention among its prerequisites. The reason its README gives is model availability: `claude-fable-5` is not available under zero data retention. An organization set to zero data retention therefore does not meet the quickstart's requirements. The other prerequisites are Node 22 or newer, the `ant` CLI 2.0 or later, and API credentials with the Managed Agents beta.